**Q: Can someone show Python for splitting text by character count, with some text shared between pieces? It's for RAG with Claude on Vertex AI.**

This basic function does character-based chunking with overlap for a RAG (Retrieval Augmented Generation) pipeline:

```python
def chunk_by_char(text, chunk_size=150, chunk_overlap=20):
    chunks = []
    start_idx = 0
    while start_idx < len(text):
        end_idx = min(start_idx + chunk_size, len(text))
        chunk_text = text[start_idx:end_idx]
        chunks.append(chunk_text)
        start_idx = (
            end_idx - chunk_overlap if end_idx < len(text) else len(text)
        )
    return chunks
```

Each pass sets `end_idx` at most `chunk_size` characters ahead, capped at the text's length, and appends that slice. If text remains, `start_idx` moves to `end_idx - chunk_overlap`, so the next chunk repeats the last 20 characters by default. Otherwise `start_idx` becomes `len(text)` and the loop ends.